**Rank the Claude build options for me, DIY to hands-off.**

*Just the order, plus one line each.*

Going from most developer control to most work offloaded to Anthropic:

1. **Messages API.** You write the agent loop, meaning the cycle that drives the agent, and you run your own tools and infrastructure.
2. **Claude Agent SDK.** It supplies the agent loop and tool execution, inside a process that you operate.
3. **Claude Managed Agents.** Anthropic hosts the agent loop, tool execution and the runtime for you.

Each step down the list moves more of the implementation to Anthropic and leaves less under your direct control. The Messages API is the do-it-yourself end, Claude Managed Agents is the hands-off end, and the Claude Agent SDK sits between them.